**Q: How do I let Claude call my custom tool from a script instead of directly? Python SDK.**

That is programmatic tool calling on the Claude API, and it takes two changes to the `tools` list. Add the code execution tool, then mark your custom tool as callable from it with `allowed_callers`:

```python
SCRIPTS = "code_execution_20260120"
sandbox = {"type": SCRIPTS, "name": "code_execution"}
tools = [sandbox, LIST_CLAIMS | {"allowed_callers": [SCRIPTS]}]
```

Here `LIST_CLAIMS` is an ordinary tool definition, a dict with `name`, `description` and `input_schema`. The value in `allowed_callers` is the code execution tool's type string. Your code still runs the tool: every call the script makes goes out to your application and back. Expect a fixed overhead for starting the container and writing the script.